**Q: C# dev. Where do I see scan progress for a Claude Enterprise plugin version that's stored but still waiting? The plugin object looks unchanged.**

Fetch the version, not the plugin. The plugin's `ContentScan` (the C# and Go name for `content_scan`; Java and PHP use `contentScan`) does not describe a version that is waiting for its content scan. The timestamp won't reliably help either: storing that version might not change the plugin's `UpdatedAt` (`updated_at` in the API, `UpdatedAt` in Go as well, `updatedAt` in Java and PHP).

The waiting version is normally the newest one, which `latest_version_id` identifies. Read it through the Plugins API and check the scan result on that version:

```
GET /v1/organizations/plugins/{plugin_id}/versions/{version}
```